# Resuming an interrupted Claude Tag authorization server registration

An admin is connecting an OAuth 2.0 authorization server to Claude Tag on the **Federated agent access** page. She clicks **Register server**, reaches the dialog's second step, and closes it before choosing a bundle. Later she finds the server's audience address in the **Gateways** table.

**Why the row exists.** Registration records the identity token's audience as a gateway. The audience is the **Issuer URL** value, or the token endpoint when that field was left empty. Its check reads **Skipped**, because the connection check, the probe that the console runs for gateways, doesn't run for token endpoints. Closing the dialog doesn't undo the registration, so the address continues to count toward the organization's limit of 5 gateways.

**What to avoid.** The row offers **Add to bundle**. Using it connects the address as a gateway, and after that the authorization server can't be connected.

**How to finish.**

1. In **Authorization servers**, click **Connect an authorization server** again.
2. Enter the same **Token endpoint** and the same **Issuer URL** as before.
3. Select the checkbox **This authorization server checks that each token's subject belongs to your organization** once more. This returns you to the second step.
4. Add the API hosts, choose a bundle, and click **Connect server**.

**What changes afterward.** The chosen bundle gains a connection with the API hosts under **Allowed hosts**, and the connection applies in every place where that bundle does. On Claude's requests to those hosts, Agent Proxy attaches the server's access token in an `Authorization: Bearer` header. The bundle choice deserves care, since an organization can connect a given token endpoint only once, in a single bundle.